`CLAUDE_CODE_STARTUP_FAILURE_RESULTS` is a Claude Code environment variable that affects sessions started with `--output-format stream-json`. Some startup failures normally end with output on stderr alone. When the variable is `1`, such a session writes a result message that names the reason Claude Code refused to start. It requires Claude Code v2.1.274 or later. Set it in the shell before launching the session:

```bash
export CLAUDE_CODE_STARTUP_FAILURE_RESULTS=1
```